Ads by Markifact, a Claude marketplace plugin made by Markifact, is described in its listing as "One ads MCP in place of a separate Google Ads MCP, Meta Ads MCP and TikTok Ads MCP". In other words, the listing's claim is that a single connection for advertising covers what would otherwise take a dedicated MCP for each of those three platforms.